**Q: We list our plugin marketplace in the repo's settings file. Shouldn't a cloud session pick it up automatically, since the file is committed?**

It won't in an Anthropic-hosted environment. A repository can declare plugin marketplaces under the `extraKnownMarketplaces` key in `.claude/settings.json`, but a Claude Code cloud session in that kind of environment doesn't add them. The settings file is present in the clone, and the session still leaves those marketplaces out. This statement covers Anthropic-hosted environments specifically. A self-hosted environment, where sessions run on your organization's own runners, has its own rules for which repository's settings apply.